**What's ROAM?**

ROAM is a risk management framework that sorts each risk into one of four states. The stakeholder-update skill in Anthropic's product-management plugin sets them out along with what to record for each:

- **Resolved** means the risk is no longer a concern, and you document how it was resolved.
- **Owned** means it is acknowledged and someone is actively managing it, so you state the owner and the mitigation plan.
- **Accepted** means it is known but the team chooses to proceed without mitigation, and you document the rationale.
- **Mitigated** means actions have brought it down to an acceptable level, and you document what was done.